**`user-added` and `user-removed` (Zoom Video SDK for Web)**

`user-added` and `user-removed` are the Zoom Video SDK for Web events for participants entering and leaving a session. On `user-added`, the handler fetches the participant list with `client.getAllUser()` and renders video for users whose `bVideoOn` flag, meaning video is enabled, equals `true`. On `user-removed`, it reads `userId` from the payload and cleans up the departed participant's video element by calling `detachVideo` on the media stream.

```javascript
client.on('user-added', (payload) => {
  const users = client.getAllUser();
  // Render videos for users with bVideoOn === true
});

client.on('user-removed', (payload) => {
  const { userId } = payload;
  stream.detachVideo(userId);
});
```